# Code review: batch tool handler that is never reached

A Python developer following the Claude Academy course "Claude with Google Cloud's Vertex AI" submitted a change that adds a batch tool. A batch tool is a developer-defined tool, named `batch_tool`, that takes a list of other tool calls, and it serves as a workaround for getting Claude to make several calls at once. The change includes the handler and the application's existing router:

```python
def run_batch(invocations=[]):
    batch_output = []
    for invocation in invocations:
        name = invocation["name"]
        args = invocation["arguments"]
        tool_output = run_tool(name, args)
        batch_output.append({"tool_name": name, "output": tool_output})
    return batch_output

def run_tool(tool_name, tool_input):
    if tool_name == "get_current_datetime":
        return get_current_datetime(**tool_input)
    elif tool_name == "add_duration_to_datetime":
        return add_duration_to_datetime(**tool_input)
    elif tool_name == "set_reminder":
        return set_reminder(**tool_input)
```

**On `run_batch`: approved.** When Claude uses the batch tool, the application has to process the invocation list and execute each entry itself, and this loop does so. It reads `name` and `arguments` from every invocation and hands them to `run_tool`, so batched calls reach the same functions as direct ones. Each entry in the returned list pairs `tool_name` with `output`.

**On `run_tool`: change requested.** The router handles the three existing tools, but no branch matches `batch_tool`. A batch call from Claude would pass through every condition, and `run_batch` would never execute. Add this branch at the end of the chain:

```python
    elif tool_name == "batch_tool":
        return run_batch(**tool_input)
```

Unpacking `tool_input` with `**` passes Claude's `invocations` list into the parameter of the same name in `run_batch`. With the branch in place, the two functions call each other: `run_tool` dispatches the batch, and `run_batch` sends each individual call back through `run_tool`.